**Q: Accept edits mode, nightly cloud task in Claude Code. Will it stall waiting for approval to publish a brand-new artifact?**

It doesn't have to. In Accept edits mode, when the task's schedule or the **Run now** action starts the run, Claude can publish a new artifact without asking, and that artifact starts private.

The exception is a publish that declares runtime capabilities for the page, such as connector calls or file downloads. There, Claude either asks first or can't add those capabilities. The no-prompt allowance also covers only those two ways of starting a run, so API and GitHub triggers don't get it. Cloud scheduled tasks in Claude Code are in research preview.